The Tavily plugin for Claude Code lists several key features for controlling web queries. It supports filtering by domain and by time range. It offers multiple search depths, which run from ultra-fast to advanced. Queries can also be specialized by topic, with three topics named in its Claude marketplace listing: general, news and finance.